Who decides whether a QuickDesign video uses the image-to-video model? Under the QuickDesign skill, Claude does not make that selection on its own. When the option comes up, Claude either falls back to Seedance 2.0 reference-to-video (`seedance-2.0-r2v`) or puts the question to the user via `AskUserQuestion` and lets the user pick explicitly. This follows cardinal rule #0 of the skill's `SKILL.md` and applies to `seedance-2.0-i2v`, Seedance 2.0 Image-to-Video.